**One unreadable file out of 200 shouldn't sink the whole batch. Can I tell a Managed Agents workflow how to cope, and how to divide things up?**

Yes, with plain-language instructions to the agent. In Claude Managed Agents (beta; workflow runs aren't available on Amazon Bedrock), the agent writes the workflow, a program that runs many agents, and your instructions can guide how that run does its work. Failure handling, the split and a time limit can all be described:

```text
One agent failing must not fail the run. If an agent fails to read a contract, list that contract as not covered.
In a run, use one agent per contract. Then have a second agent review every contract. Anything that fails the review gets redone and reviewed again.
Give the run a one-hour time limit.
```

You can also ask to be told, when the run ends, which contracts weren't covered.